**Artifact download in the Compliance API: pass `id` or `version_id`? And is it binary like files?**

Pass `version_id`, and expect JSON. An artifact is a versioned document the assistant produces in a Claude Enterprise chat. Each entry in an assistant message's `artifacts` array looks like this:

```json
{
  "id": "claude_artifact_01HqRsTuVwXyZa2BcDeFgH4J",
  "version_id": "claude_artifact_version_01KmNpQrSt3UvWxYz5AbCdEfG",
  "title": "Dashboard Requirements Draft",
  "artifact_type": "text/markdown"
}
```

The `id` stays stable across revisions, while every new version gets its own `version_id`. The artifact content endpoint takes the latter. Where the file content endpoint streams binary data, this one returns a JSON object: `content` holds exactly that version's text, and `title` and `artifact_type` describe the artifact.